Every Monday, the developer of a running club's race planner copies entry deadlines and course changes from organizers' websites into the prompt, because Claude's training data ends before those notices were posted. The copying takes an hour, and members can't see where a date came from.

The web search tool, a stable Claude Platform tool, replaces this chore. It gives Claude direct access to real-time web content, so answers can use information newer than the model's knowledge cutoff. The search results are returned in the API response, and the answer includes citations for sources drawn from those results, which the planner can show beside each deadline. In Python:

```python
import anthropic

client = anthropic.Anthropic()

response = client.messages.create(
    model="claude-opus-5-6",
    max_tokens=4096,
    messages=[{"role": "user", "content": "When does entry close for this year's Lisbon half marathon?"}],
    tools=[{"type": "web_search_20250305", "name": "web_search"}],
)
print(response)
```